Always on is the status of adaptive thinking on Claude Fable 5.2 (`claude-fable-5-2`). In this mode the model decides how much to think, steered by the effort parameter. It can't be turned off, and it is the only thinking mode that Claude Fable 5.2 has. Extended thinking, the manual `budget_tokens` mode, belongs to earlier models and is not an alternative on this one.